"It won't open for me," writes the freelancer whom Jonas, an agency project lead, just sent a Claude Code session link. Jonas opens it fine himself, which tells him nothing about what others can see.

Visibility is the first thing to check, and it can block a recipient in three ways. The session may still be set to **Private**. The person may not be signed in to claude.ai. Or the link was shared as **Team**, and the recipient is outside the sharer's organization.

Jonas's agency is on a Team plan, where the only options are **Private** and **Team**, and the freelancer isn't a member, which explains the failure. **Public** links are offered on Max, Ultra, and Pro plans, and even those require the recipient to be signed in to claude.ai.